After twenty-five years of teaching constitutional law, Professor Adeyemi assumes he has little to add to his faculty's discussion of AI because he is not technical. He has been leaving the decisions to younger colleagues who use the tools more often.

The Claude Academy lesson "AI's impact and your discipline", part of the course on teaching AI Fluency, argues that what he already knows is essential. It defines disciplinary expertise as an understanding of a field's core values, methods, and ways of thinking, and it treats that expertise as necessary for navigating the disruptions AI brings. The lesson names three kinds of expertise that together form the foundation for meaningful AI integration: disciplinary, pedagogical, and assessment expertise. For Professor Adeyemi, these are his knowledge of legal reasoning, his experience teaching it, and his skill at judging student work.